"Not tax advice" and "For review by your accountant" appear with the prepared date under a second-level (H2) heading that reads "1099 prep list" and gives the tax year. Six more sections follow that header: a summary, a table of 1099-NEC candidates, an action list for missing W-9 forms, a near-threshold table, a payment processor note, and finally a next steps checklist. The seven-part document is the 1099 prep package from tax-season-organizer, a skill in Anthropic's Small Business plugin.